**Pointing Argo CD at a verified MCP tunnel chart, by version**

How an Application refers to the verified chart of a new Claude Enterprise MCP tunnel release depends on the Argo CD version. Before 3.1, the chart is copied into a registry under your control whose tags are immutable, and the Application names its exact version. From 3.1 on, once the upgrade checks have passed, the Application identifies the chart by digest, which is set in `targetRevision`.